**Q: I've worked with APIs where one "admin write" permission unlocks all changes. Does Claude Enterprise user management do that?**

It doesn't. The Admin API splits changes across two scopes on the Enterprise Admin API key:

- `write:members` is required for `POST` and `DELETE` on member and invite endpoints, such as changing a role, removing a member, or sending and withdrawing an invite.
- `write:rbac_groups` is required for `POST` and `DELETE` on group endpoints, such as creating, renaming or deleting a group.

A job that invites a hire and also builds a group for their team therefore needs both. One case combines them in a single call: assigning the `managed` role, whose permissions come from the custom roles attached to the member's groups, takes `write:rbac_groups` in addition to `write:members`.